**The two roles of a FileChanged matcher**

The `matcher` of a Claude Code `FileChanged` hook, which runs when a watched file changes on disk, does two jobs. First, it builds the watch list: the value is split on `|`, and each segment is registered as a literal filename in the working directory. Second, when a watched file changes, the value filters which hook groups run, using the standard matcher rules against the file's basename. Regex patterns aren't useful here, since `^\.env` would watch a file literally named `^\.env`. This value watches exactly two files:

```json
"matcher": ".envrc|.env"
```